In the S&P Global plugin's `earnings-preview-single` skill (anthropics/financial-services repository), two Kensho Grounding `search` queries cover analyst sentiment:

```
[TICKER] analyst ratings price target upgrades downgrades
[TICKER] risks bear case concerns investors
```

For the first, Claude records recent upgrades and downgrades, the price target range, and summaries of the bull and bear theses. For the second, Claude records key debates, bear arguments and swing factors for the upcoming print, meaning the company's next earnings report.